When a connected tool is missing, Anthropic's commercial-legal plugin (claude-for-legal repository) has a defined fallback. A team with no Slack gets alerts and stakeholder summaries inline rather than posted. Lacking document storage such as Drive, SharePoint or Box, the user uploads agreements for every review. If e-signature such as DocuSign is absent, signature routing happens outside the plugin. Where no contract lifecycle management (CLM) system such as Ironclad or Agiloft is available, records are kept manually and renewal-tracker works from a local register. These four fallbacks appear in the practice profile's "Available integrations" table.